**New to multi-agent setups. My Claude agent reviews each module of a repo in turn, and the reviews don't depend on one another. How do I shorten that?**

Run subagents side by side. On the Claude API, parallel subagents are the latency lever for independent subtasks that currently run one after another, and your module reviews match that shape. Each subagent can have its own model and its own effort setting, so a simple module need not get the same configuration as a hard one.

Watch the bill when you do this. Every subagent reads its own context, so cost can rise. Prompt caching won't absorb that for a simultaneous launch either, because requests sent together don't share a cache.